**A Claude API response came back with an `anthropic-workspace-id` header starting with `wrkspc_`. We never created any workspaces, so what is this value?**

That value is the ID of your organization's default workspace. Workspace IDs on Claude Platform use the `wrkspc_` prefix, as in `wrkspc_01JwQvzr7rXLA5AGx3HKfFUJ`, and the default workspace that every organization has gets an ID of this form like any other workspace.

API responses carry the default workspace's ID in the `anthropic-workspace-id` response header, which is where you noticed it. The same ID shows up in a second place: when a Developer API key is scoped to the default workspace, the key's `scope` field holds it.